ABC Legal tracks every dollar of AI spend, broken out by vendor, tool, team and use case. Spend climbed through spring 2026 as its Claude Managed Agents fleet went live, then started falling in July while usage kept growing, a result of efficiency work. Anthropic's August 17, 2026 story describes the company's approach to cost as deliberate: push spend toward vertical, operational tools and agents where return is measurable, while keeping horizontal chat and ideation usage broad and costs in check.